Output quality for client-facing work, security for confidential client information, and the ability to serve several departments with differing needs were among the factors behind TRY's choice of AI vendor. In the Norwegian communications group's comparison of several solutions, Claude's responses came out as more nuanced, creative and trustworthy than those of other tested models, according to Anthropic's case study. TRY therefore selected Claude Enterprise.